At a parking-meter company, a developer triple-checks the path of a request for Claude activity events, because the response says 404. The path is right. The deployment left the secret's environment variable empty, so the request went out with no credential.

The Compliance API answers this case with a 404 (Request not authenticated) instead of a 401. The same happens when the key is of another type, meaning neither a Compliance Access Key (`sk-ant-api01-...`) nor an Admin API key (`sk-ant-admin01-...`). This applies to every endpoint except organization settings and Security posture.

A 401 for a key means that one of the two recognized key types was sent and failed to authenticate. When a call such as `GET /v1/compliance/activities` unexpectedly returns 404, confirm that `x-api-key` is present and that its value starts with one of those two prefixes.